# Three `/fast` errors behind an LLM gateway in Claude Code

An LLM gateway is a proxy that an organization runs between Claude Code and the model provider, with its address set in `ANTHROPIC_BASE_URL`. Claude Code has an availability check for fast mode, and a gateway setup can break that check in three ways. The wording of the `/fast` message tells you which one applies.

**`Fast mode unavailable due to network connectivity issues`**

Ordinary inference requests work, yet `/fast` fails. The availability check goes straight to `api.anthropic.com` and doesn't follow `ANTHROPIC_BASE_URL`, so it fails on a network that blocks direct egress. Allowlist `api.anthropic.com` if egress is blocked, or set a skip variable.

**`Fast mode is currently unavailable`**

The session authenticates with a gateway-issued key in `ANTHROPIC_API_KEY`. While the base URL points at the gateway and the key isn't in the format of an Anthropic API key, Claude Code doesn't send the check. If no earlier successful check is cached, it treats fast mode as unavailable. The fix is:

```bash
export CLAUDE_CODE_SKIP_FAST_MODE_NETWORK_ERRORS=1
```

**`Fast mode has been disabled by your organization`**

This message can appear even though the organization has fast mode enabled. The check requires a claude.ai login or an API key. A session that holds only the bearer token in `ANTHROPIC_AUTH_TOKEN` has neither, so Claude Code reports fast mode as disabled without sending the check. The fix is:

```bash
export CLAUDE_CODE_SKIP_FAST_MODE_ORG_CHECK=1
```

The first message comes from a check that was sent and blocked. The other two come from a check that was never sent, because of the kind of credential in use.